A student assigned to a family law matter has no idea where to begin looking, and her roommate suggests simply asking an AI for cases to cite.

Claude for Law School Clinics, a plugin in Anthropic's anthropics/claude-for-legal repository, offers something narrower. Running `/research-start [issue]`, with her legal issue in place of the bracketed word, produces a research roadmap with three kinds of content: statutes, areas of case law and search terms for Westlaw.

The plugin's README puts the warning in bold: "Leads, not authoritative citations." Students verify everything. She uses the roadmap to decide what to look up and confirms each item before relying on it. The command makes heavy use of the marker `[VERIFY: claim — check source]`, which flags a claim stated as likely but unverified.